An organization under HIPAA keeps its own code exempt when Claude Code holds mods and settings hooks to administrator blocks. The exemption covers a settings hook that is known to be the organization's, while one with an undetermined owner meets the same refusal as a hook from a person or a repository. Even exempt calls are stopped at the gateway of any connector that the organization blocked. The `hipaa-default` mod makes this ownership decision from `next.origin.isOrganizations`.